**Did someone typo the import? I've always written `streamablehttp_client`.** *The Python worker I inherited for Claude Managed Agents has an extra underscore.*

It isn't a typo. Version 1.24 of the `mcp` package renamed `streamablehttp_client` to `streamable_http_client`, so this import works on 1.24 or later:

```python
from mcp.client.streamable_http import streamable_http_client
```

For wrapping an MCP server as custom tools in Claude Managed Agents (beta), install the Anthropic SDK with its `mcp` extra and set that version as the floor for the MCP SDK:

```bash
pip install "anthropic[mcp]" "mcp>=1.24"
```

Both the script that declares the tools on the agent and the self-hosted worker that serves them use the newer name.